**The clinical-trial-protocol-skill: a modular workflow for protocol writing**

Anthropic's life-sciences GitHub repository hosts the Life Sciences Marketplace for Claude Code, a collection of skills, which are domain-specific workflows that extend Claude's expertise. One of them, the clinical-trial-protocol-skill, generates clinical trial protocols for medical devices or drugs. Its starting point is an intervention idea, meaning the device or drug to be studied, and its architecture is described as modular and waypoint-based.

The modularity lies in how the work is divided. Every step of the workflow is an independent subskill, kept as its own file in the `references/` directory:

```
references/
├── 00-initialize-intervention.md
├── 01-research-protocols.md
├── 02-protocol-foundation.md
├── 03-protocol-intervention.md
├── 04-protocol-operations.md
└── 05-generate-document.md
```

The numeric prefixes match the step numbers, from collecting device or drug information in Step 0 to NIH protocol generation in the last file. How many of the steps run depends on the mode. Research Only Mode covers Steps 0-1, while Full Protocol Mode covers Steps 0-5.

Waypoints are the files in which the workflow saves its analysis data, and they let information given early reach later steps. When initializing the intervention in Step 0, a user may hand over substantial documentation, technical specifications or research data. The skill preserves that material in the waypoint file `intervention_metadata.json`, under a field called `initial_context`. Later steps reference the field so that protocol development is better informed.